On macOS, an app embedding Zoom meetings reads AI Companion status as a `BOOL` from `isAICompanionEnabled` and reads the available features as an `NSArray` of `NSNumber` values from `getAvailableFeatures`. The partner-built Zoom plugin for Claude demonstrates this in Objective-C with the Zoom Meeting SDK. The meeting service comes from `[[ZoomSDK sharedSDK] getMeetingService]`, and sending it `getAICompanionController` produces the object behind both calls, a `ZoomSDKMeetingAICompanionController`.

```objc
#import <ZoomSDK/ZoomSDK.h>

ZoomSDKMeetingService *meetingService = [[ZoomSDK sharedSDK] getMeetingService];
ZoomSDKMeetingAICompanionController *aiController = [meetingService getAICompanionController];

BOOL isEnabled = [aiController isAICompanionEnabled];
NSLog(@"AI Companion enabled: %d", isEnabled);

NSArray *features = [aiController getAvailableFeatures];
for (NSNumber *feature in features) {
    NSLog(@"Feature: %@", feature);
}
```